REVIEW.md in the anthropics/anthropic-cli repository tells reviewers of the `ant` CLI to report three kinds of client code as Important, as well as functional bugs. The first is a client-side copy of validation that the API does. The second is code that validates, reorders, defaults or drops part of a request the caller built. The third is code that fails on an enum member, union variant or field that the current version does not know.